When Anthropic rotates a signing key for the Access Transparency transparency log (beta), anyone using Anthropic's open-source verifier installs a different release on the switch date, namely the one containing the new key. The step is necessary because the verifier does not take the API's word on which key is trustworthy. It checks checkpoint signatures against keys compiled into the release, taken from Anthropic's published key fingerprints, with at least one key per release. The tool built this way is `axt-verify`.